A student at a workshop wonders whether her bot is actually linked to the shared event, or only running on her laptop.

In Agent Battle, the Claude Managed Agents workshop in anthropics/cwc-workshops, the bot connects outbound to an event server, and the cloud agent reaches it through that relay connection. The health check in the `/cwc-fix` command tests both ends:

```bash
. .env.setup 2>/dev/null
[ -n "${RELAY_URL:-}" ] && curl -fsS -m 5 "${RELAY_URL%/}/p/${RELAY_KEY}/status" 2>&1 || echo "(no .env.setup — run ./setup.sh first)"
curl -fsS -m 5 "${LEADERBOARD_URL:-http://localhost:8888/api}/leaderboard" 2>&1 | head -c 200 || echo "(unreachable)"
```

Relay registration is checked by sourcing `.env.setup` and requesting the status path built from `RELAY_URL` and `RELAY_KEY`. The "(no .env.setup — run ./setup.sh first)" message appears when `RELAY_URL` is unset and also when the request itself fails. The event server is checked through its leaderboard endpoint, which falls back to `http://localhost:8888/api` when `LEADERBOARD_URL` isn't set.